**Q: What's the gotcha people miss when writing recovery code for a rejected fallback credit retry on Claude Platform? I have plenty of experience with retry loops and want the platform-specific trap.**

Watch for server tools executing a second time. The situation arises when the Claude API rejects the credit token attached to a fallback credit retry and your application has to try again. A recovery path written without tools in mind can cause server tools to run twice. The step-down pattern, in which the application moves through simpler retries after the rejection, is built to avoid that duplicate execution. Compare your loop against the example titled "Recovering from a rejected fallback credit retry" and confirm that no step repeats a server tool run.